An application that gets its web data through Exa, Tavily, Perplexity or Firecrawl can be moved completely over to the appropriate Parallel products while it keeps behaving as before. The skill described as doing this is `migrate-to-parallel`, which ships with Parallel, the Claude marketplace plugin for web search, research and scraping.